Asked what else fills his week, Victor, an impatient 3L, types "just build it." He has given his weekly hours and doesn't feel like listing his commitments.

The `study-plan` skill in the Law Student plugin of Anthropic's claude-for-legal repository normally runs a life-context check, which compares stated study hours with job, family, commute and other demands. When a student declines to share that context, the skill tells Claude to respect the choice. Because the hours are then untested, Claude is also told to record the assumption as an entry in `confidence_flags`:

```
Life-context check declined; plan assumes [N] hours/week is sustainable. Revisit at end of week 2 if adherence is below [X]%.
```

Victor gets his plan at the hours he stated, with a note to look at them again at the end of week 2 if his adherence is low.